**I'm on Claude Opus 4.8. Do the Claude Opus 5 steps for Claude Fable 5.2 apply to me?**

*A teammate migrated a Claude Opus 5 service already. Mine skipped that version. Can I follow the same checklist?*

Yes, with `claude-opus-4-8` as the model ID you replace. The steps transfer because Claude Opus 4.8 and Claude Opus 5 are alike where it matters here. Each accepts `thinking: {type: "disabled"}`, forced tool choice and the `computer_20251124` tool, returns text between tool calls as `text` blocks, and is available under legacy zero data retention (Legacy ZDR).

Claude Opus 4.8 and earlier models also have additional changes, which win wherever the two sets differ. For example, Claude Opus 4.8 supports Priority Tier and Claude Fable 5.2 doesn't.